# Incident walkthrough: why one Rust call retried and another didn't

Consider a service built on the Anthropic Rust SDK (beta) during a short run of 5xx server errors from the Claude API. Ordinary `client.messages().create()` calls recovered without help, while a `client.messages().batches().create()` call failed on its first attempt. Both outcomes match the SDK's rules.

**The calls that recovered.** The default is up to two retries, which makes three attempts in total. Connection errors, timeouts, 408 Request Timeout, 409 Conflict, 429 Too Many Requests and 5xx server errors all qualify.

**The call that didn't.** Some create methods, batch creation among them, follow a narrower rule so that a retry doesn't produce duplicate resources. They are retried only after a 429 or when the SDK can't connect, so a 5xx response went straight back to the caller.

**Headers that affect retries.** A response can include `x-should-retry` with the value `true` or `false`, and the SDK then obeys that header in place of the status code. The pause between attempts comes from the `retry-after` header, with a short exponential backoff when that header gives no wait.

**Follow-up changes.** The team raises the limit on one important message call with `max_retries()`, which can also be set for the whole client through `ClientBuilder::from_env().max_retries(0).build()?` (zero disables retries). They also log rate limits. A failed call returns a `CallError`, and its `Api` variant holds errors reported by the API:

```rust
match client.messages().create(params).max_retries(5).await {
    Ok(message) => println!("{}", message.text()),
    Err(CallError::Api(error)) if error.kind() == ApiErrorKind::RateLimit => {
        eprintln!("Rate limited: {error}");
    }
    Err(error) => return Err(error.into()),
}
```